An advisor asks for a client's private-fund review with activity cut off at quarter end. She wonders whether that date will also freeze the cash balance or hide payments due later.

It does neither. In Anthropic's Claude for Financial Advisors plugin, the `alts-brief` skill's read of the portfolio platform (Orion Connect, Addepar or Envestnet) is time-bounded in parts, and the dispatch tells its extractor the window for each part.

Balances, the IPS (investment policy statement) target and household AUM (assets under management) are the latest the platform reports. Private-fund cash movements cover the lookback window, which defaults to the time since the last brief or trailing 12 months for a first brief, and which ends at the advisor's cutoff date if one was given. Upcoming capital activity is every future-dated call the platform returns, never cut to the lookback.